**Q: New here! I've figured out that hooks run shell commands automatically at certain moments in Claude Code. Are they the only way to customize it, or should I know about other options before I build everything as a hook?**

Hooks are one of several ways to extend Claude Code. Three others cover different needs:

- **Skills** give Claude additional instructions and executable commands.
- **Subagents** run tasks in isolated contexts.
- **Plugins** package extensions so you can share them across projects.

Use a hook when an action must always happen at a given lifecycle point. To give Claude more instructions or commands to work with, write a skill. Work that should run in its own context belongs in a subagent, and a plugin is the choice for reusing extensions in several projects.